**Running Claude Code workflows in many repositories**

A team with many repositories can avoid repeating the whole setup in each one. A single organization-level install of the Claude GitHub App covers either all repositories or a chosen list. One organization-level Actions secret replaces the per-repository copies of the credential. The job itself can live in a reusable workflow that the repositories call, or the workflow file can be added to each repository. This is how the Claude Code GitHub Action is set up for an organization, whereas quick setup and manual setup each handle a single repository.